**Who runs the browser when Claude works with webpages?**

When Claude acts on webpages in a browser that you host, three things alternate: Claude (for example `claude-opus-5-6`) requests actions, your browser-driving code performs them, and your application reports what happened. A text answer from Claude ends the exchange. This repeating cycle is an agent loop, the browser-driving code is called the executor, and the requested actions are member tool calls. The Claude API feature built this way is the browser use tool, declared as `browser_toolset_20260801`. It isn't currently available in Claude Managed Agents.